Before asking the primary owner for an Enterprise Admin API key, list what the integration will do with the Spend Limits API for Claude Enterprise. If it only looks up a configured spend limit or views members' requests for a higher limit, request `read:spend_limits`. If it sets or removes an individual member's override, or approves or denies a request, it needs `write:spend_limits`. A job that lists pending requests and then resolves them makes both kinds of call, so its key needs both scopes. Claude Console organizations have no access to this API.